**A missing form field does not mean memory is off limits**

Finding no way to pick a memory store while configuring a deployment in the browser can look like a product restriction. For Claude Managed Agents (beta) deployments that target a self-hosted environment, it reflects what the Console's deployment form leaves out. The same deployment can receive a `memory_store` resource when you use the API or an SDK. Memory stores remain unavailable to self-hosted sessions on Claude Platform on AWS and Claude Models on Google Cloud (Anthropic managed).